**Worked Example: Clearing a Backlog with QuickBooks in Claude**

Suppose a shop owner has fallen a few months behind on the books and has installed the QuickBooks in Claude plugin, which Anthropic launched with Intuit on December 8, 2026.

*The backlog.* The owner begins with "Catch me up on my books for November." Using the plugin, Claude can work through the bank feed and categorize the backlog, match transactions to invoices and bills, and reconcile the accounts against bank statements. The owner reviews and approves the changes before they are saved.

*A recurring vendor.* One vendor always goes in the same category, so the owner tells Claude to remember that as a rule. The rule needs the owner's approval before it is used.

*Money coming in and going out.* The owner asks "Which customers owe me money?" and can have a reminder email drafted for anyone late on an invoice. The question "Can I cover payroll this month?" checks whether there is enough cash, and the same kind of check works for bills.

*A number that looks off.* After requesting the profit and loss or the cash flow, the owner can dig further by asking "Why did my expenses go up this month?"

*The record afterward.* The actions taken with the plugin are recorded in QuickBooks, and the books remain there. Each change carries a traceable ID that links to its conversation, so the owner can see what Claude proposed and what was approved. What to share with Claude is the owner's choice, and the plugin can be disconnected at any time.